The Result column, headed `Result: seconds, quality, cost`, holds the numbers in the options table of a measured latency search on a Claude API workload. It opens with the ratio to the baseline from the same pass, together with that ratio's interval, and follows with quality and cost per task. A pass runs a set of configurations interleaved over the same eval tasks, and the baseline, meaning the current setup, is always among them.